A nurse leaves tomorrow morning for a training course in another Indian city. She has her ticket and wants help with the trip itself, including knowing where her train is once the day arrives.

For this situation the RailCore plugin in the Claude marketplace provides the `travel-day` skill. It helps a passenger on the day they travel on an Indian Railways train, working from their PNR, the booking reference on the ticket. Its description says to use it when someone says they are travelling today or tomorrow, or asks where their train is, so the nurse's case qualifies the evening before as well as on the morning itself. With RailCore added to Claude, she shares her PNR, says that she travels tomorrow, and later asks where her train is.